**Q: Which tools does Anthropic's Legal Productivity Plugin connect to?**

It connects through MCP (Model Context Protocol) servers in categories that include these:

| Category | Examples | Purpose |
|---|---|---|
| Chat | Slack, Teams | Team requests, notifications, triage |
| Cloud storage | Box, Egnyte | Playbooks, templates, precedents |
| Office suite | Microsoft 365 | Email, calendar, documents |
| Project tracker | Atlassian (Jira/Confluence) | Matter tracking, tasks |

Those four are not the whole set. The plugin's `CONNECTORS.md` file has the full list of supported integrations, including CLM (contract lifecycle management), CRM (customer relationship management), e-signature and additional options.